"What is on my calendar" is a question that a GoHighLevel user can put to Claude for three periods: today, tomorrow or this week. The answer lists every visit together with the customer, the time and the status. In the Appointment Booking for GoHighLevel plugin, listed in the Claude marketplace, this overview comes from the skill named `show-schedule`.